**Briefing: SEO guidance in the draft-content skill**

*Subject.* The draft-content skill belongs to the marketing plugin in Anthropic's GitHub repository anthropics/knowledge-work-plugins. It includes instructions on SEO (search engine optimization) that apply to blog posts, landing pages and other web-facing content.

*General rules.* For such content Claude is told to do five things: suggest a primary keyword based on the topic; recommend placing it in the headline, first paragraph, subheadings and meta description; point out internal and external linking opportunities; recommend a meta description under 160 characters; and note opportunities for image alt text.

*Blog posts.* The blog outline has its own SEO item, which puts the primary keyword in the headline and first paragraph and related keywords in the subheadings. Those positions match the post's structure. The skill asks for 2-3 headline options, an introduction built on a hook (a question, statistic, bold statement or story), and 3-5 sections whose subheadings are descriptive. Each section carries supporting points, examples or data references, and the post ends in a conclusion with a clear call to action.

*Landing pages.* The SEO item in the landing page outline is a suggested meta title and meta description. The visible copy consists of a headline and subheadline, hero section text, and 3-4 benefit-driven value propositions written as bullets or sections. It also has primary and secondary CTAs (calls to action), suggestions for an FAQ section, and a social proof placeholder that indicates where a testimonial or stat would sit.